**Half our fleet egresses over IPv6. Is that a problem for IP allowlisting in our Claude organization, and which address of each machine do I use?**

IPv6 is fine. The IP allowlist (in beta) takes IPv4 and IPv6 alike, and each entry is either one address or a CIDR range:

```
203.0.113.5
203.0.113.0/24
2001:db8::/32
```

Ranges can be no broader than `/8` for IPv4 or `/32` for IPv6.

As for which address: use the public one, meaning the address your traffic has when it exits your network. Anthropic compares each covered request's public IP address with the list. Private ranges, `10.0.0.0/8` for example, should be left off.